# Code review: a wrapper script around `claude agents`

The script below wraps agent view, Claude Code's research-preview screen for background sessions. The first command was meant to list sessions as JSON, and the second to open the view for one project.

```bash
claude --add-dir ../shared-lib agents --json
claude agents --cwd ./app --settings ./team.json --add-dir ../lib ../tools
```

**Line 1: the flag is in the wrong place.** `claude agents --json` prints sessions as a JSON array and exits, but here `--add-dir` comes before `agents`, so the command fails with an `unknown option` error. `--mcp-config` causes the same failure in that position. Keep both after `agents`. The flags `--settings`, `--setting-sources` and `--plugin-dir` are more forgiving and work on either side.

**Line 2: two paths follow one flag.** `claude agents` doesn't support space-separated values like `--add-dir ../lib ../tools`. Each additional directory that needs file access gets its own `--add-dir`. The same once-per-value rule covers `--plugin-dir`, which loads a plugin from a local directory, and `--mcp-config`, which loads MCP servers from a file or JSON string.

**Line 2: the settings file must exist.** `--settings` overrides settings for agent view and for the sessions dispatched from it. If `./team.json` is missing, Claude Code exits with `Settings file not found`. Make sure the file is present, or supply an inline JSON string, which the flag also accepts. If the goal is only to load particular settings sources, `--setting-sources <sources>` does that.

**Line 2: `--cwd` is fine.** Plain `claude agents` opens agent view, and `--cwd <path>` scopes it to sessions started under that path.

Revised version:

```bash
claude agents --add-dir ../shared-lib --json
claude agents --cwd ./app --settings ./team.json \
  --add-dir ../lib --add-dir ../tools
```